**Channel replacement in Claude Tag Terraform configuration**

Channel replacement is what happens when you change `slack` on an `anthropic_beta_claude_tag_slack_channel` resource to another channel. The `slack` attribute holds Slack's own `workspace_id` and `channel_id`. With the resource's deletion protection off, the replacement removes the first channel from Claude Tag and deletes that channel's sessions and memory. There is no way to undo it, so don't make this change. The resource is part of Anthropic's Terraform provider and uses the Claude Tag API, a beta for Claude Enterprise organizations only.